**Q: What exactly is "fallback credit" on Claude Platform? Is it free usage I get after a refusal?**

Think of it as a billing rule for one particular retry, not a pool of free usage. Safety classifiers on some Claude models can refuse a request, and you may then retry it on another model. With prompt caching, which reuses a cached prompt prefix, storing that prefix is charged as a cache write. Fallback credit bills the retry as if the conversation had been on the second model from the start. The practical result is that you do not pay the prompt-cache write twice. The retry is still billed, just on that basis.